**Q: Which setting kills desktop extensions on a machine completely, both old and new?**

Use the Claude Desktop device key `isDesktopExtensionEnabled` with the value `false`. It has two effects on that computer: extensions that are already installed stop loading, and members can't install new ones. A device key is delivered by your device management tool, through a configuration profile on macOS or under `HKEY_LOCAL_MACHINE` in the Windows registry, and it applies to whichever account signs in. Since this key turns extensions off, it takes priority over your organization settings. Avoid it on computers where members need an extension that your organization uploads, because they won't be able to install that one either.